Hana is building an onboarding tool that adds new hires to the right teams in Claude, and she isn't sure which permissions to tick for its credential.

For a parent-level API key, created on the API keys page of the centralized management console at admin.claude.com (in beta on Enterprise plans), permissions are called scopes. The group scopes, `read:rbac_groups` and `write:rbac_groups`, let a key read or manage groups and their members, which is what her tool needs. Compliance scopes, such as `read:compliance_activities`, give a key access to the Compliance API, and they may not appear until the Compliance API switch is on.

One scope carries a warning. A key with `delete:compliance_user_data` can permanently delete data in any organization under the parent, so it has to be confirmed before it is created.